High concurrency is the condition under which an async Python workload calling the Claude API should look beyond the Anthropic Python SDK's standard setup. Left alone, `AsyncAnthropic` sends requests through httpx2. The option intended for heavily concurrent async use is aiohttp, and its prerequisite is an install of the package extra `anthropic[aiohttp]`.

```bash
pip install "anthropic[aiohttp]"
```